**New to this. The Code Modernization plugin talks about uplift, transform and reimagine, and they all sound like "make it modern" to me. How do they differ, and what's a delta catalog?**

They name three different kinds of move in the Code Modernization plugin for Claude Code. Uplift means going to a newer version of the technology you already use, for example Java 8 to 17. Transform means rewriting the code in another technology. Reimagine means rebuilding the system on a new architecture.

The delta catalog concerns version moves. It lists the things the newer version breaks, limited to those that your code actually uses.